Drafting a book-length manual of 180K tokens in one Claude Opus 5.5 response runs past the model's standard max output of 128K tokens. That 128K number describes only the synchronous Messages API. Up to 300k output tokens become possible, in beta, when the developer submits the work as a batch. The route is the Message Batches API, and the header that raises the limit there is `output-300k-2026-03-24`.